**Is there real, longer Java code somewhere for Claude structured outputs with a hand-built schema? Every snippet I find stops at a few string fields.**

Yes, the Claude Java SDK repository includes one. Open `anthropics/anthropic-sdk-java` on GitHub and look for `StructuredOutputsRawExample.java` at this path:

```text
anthropic-java-example/src/main/java/com/anthropic/example/StructuredOutputsRawExample.java
```

It is more extensive than the flat contact-extraction sample: the schema it builds is nested and includes arrays and descriptions. "Raw" means the schema is supplied as plain JSON rather than derived from a Java type, which suits schemas from files, OpenAPI specs or runtime code. When you adapt it, set `additionalProperties` to `false` on every object, nested ones included, and remove unsupported features, which return a 400 error.